During budget season, a finance controller at a large consumer company notices how much money goes each year to checking that ads, posts and partner materials follow the house style. He asks whether any company has cut that line sharply without letting quality slip.

Anthropic's case study on brand.ai reports such a result. Brand.ai runs a brand management platform powered by Claude, and the case study says its enterprise clients reduced brand compliance costs from $5M per year to a small fraction of that amount. Brand compliance here is the work of keeping output in line with brand standards. The case study says consistency improved while costs fell, and it links the result to automating routine brand management tasks. The controller should note that the case study gives no exact figure for the new cost, only "a small fraction."